An Owner at a translation-marketplace company wants to switch off the security review screen in claude.ai for a while, and asks the developer who maintains the team's dashboards whether anything depends on it.

The control is **Turn off Security Center**. It is in the actions menu at the end of the header row on the Security posture page, which is headed **Security Center**. An **Owner**, a **Primary owner**, or a member whose custom role has **Owner access** can turn the page off and on.

The developer should check for one dependency first. Once the page is turned off, the Compliance API's Security posture endpoint returns 404 for the organization, and it keeps doing so until the page is turned on. Any dashboard that calls this endpoint will receive that 404 for the whole period.